Regular, in-depth scanning by Anthropic's strongest models is offered at no cost to open-source projects that are eligible and decide to join. Anthropic names Claude Mythos as one of the models doing this work. The opt-in service through which participating projects receive these free scans is called OSS Scanner, and it became available to maintainers on Oct 8, 2026.